Enforcing data loss prevention rules is one reason a Compliance API workflow might remove content, and that removal can't be undone. The content is not retained, the deletion is permanent, and there is no period afterward for recovering it. Fetch the target content and place it in your archive before the workflow acts. The operation in question is a hard-delete, issued by calling a Compliance API `DELETE` endpoint.